The founder of a small tutoring company is drafting a budget for a feature that matches students' questions to past lessons. Her developer plans to use text embeddings, which are numerical vectors for measuring how related two texts are, and she needs to know what generating them will cost.

The developer has been following the Voyage AI embeddings guide in Anthropic's Claude Cookbooks. That guide explains that Anthropic does not offer its own embedding model and has partnered with Voyage AI as its preferred provider for text embeddings. It lists no prices for Voyage embeddings. Its Pricing entry says that pricing information is available on the Voyage website's pricing page, at docs.voyageai.com/pricing, "and should be checked there." To fill in her budget line, she opens that page and takes the figures from Voyage directly.